Claude Haiku 5.5 is an Active, recommended model whose alias, the model ID to use in the Claude API, is `claude-haiku-5-5`. Its context window is 1M tokens, and its maximum output is 128K tokens. Both limits are higher than those of Claude Haiku 4.5, which has a 200K-token context window and a maximum output of 64K tokens.